Every night, a cron job at an auction house asks the Claude API a fixed set of questions and compares the replies. The developer built it to catch the day when `claude-sonnet-4-6`, which drafts the lot descriptions, gets silently swapped for a stronger model.

That swap does not happen. `claude-sonnet-4-6` is a dateless model ID of the kind used since the Claude 4.6 generation, and it never begins routing to a newer or better-performing model. Anthropic leaves the weights and configuration behind an existing ID unchanged and ships an updated version under a new model ID.

Moving the lot descriptions to a newer model is therefore the developer's own edit, for example changing the ID to `claude-sonnet-5`. If the nightly job ever shows minor differences on `claude-sonnet-4-6`, the most likely cause is an update to serving infrastructure, such as sampling logic.